`platformOverrides`, an attribute of `sessionStatusLine` in Claude Desktop on 3P, sets a different status line `command` under `win32`, `darwin` or `linux`. Devices on an omitted system run the setting's own `command`, which must be set even if all three systems have one. A `win32` path starts with a drive letter; `darwin` and `linux` paths have no drive letter and no backslash. A wrongly formed path or an unknown name such as `windows` turns the status line off on every operating system. Older app versions reject the setting when this attribute is present.

```json
{
  "sessionStatusLine": {
    "command": "/usr/local/libexec/statusline",
    "platformOverrides": {
      "win32": { "command": "C:\\Program Files\\StatusLine\\statusline.exe" }
    }
  }
}
```